`authorizer@v1` is the term to search for in the new archive's documentation to find the table of action names for self-hosted Claude Managed Agents 0.20.0. The table matters if your own authorization service, also called a policy engine, controls access in place of the built-in roles. Release 0.20.0 renames some actions and splits others into narrower ones, and a rule denying an old name doesn't deny the new one. Add the new names to rules and grants before upgrading servers. Keep the old names as long as you might roll back, since the old release uses them.